When an agent on the Claude API calls many tools and needs only a small part of what they return, the rest becomes input tokens that do not influence the answer. One fix is to have Claude run those calls from code, filter the output there, and bring just the filtered result into its context. Anthropic's reported outcome on agentic search benchmarks is a 24% drop in input tokens while the score went up. The feature is named programmatic tool calling.